The helpdesk at a furniture retailer uses Claude to sort incoming tickets. Plain requests land in the right queue, but Lena, the operations manager, worries about the awkward ones: an angry rant that hides a refund request, or a message listing three problems at once.

Adding edge-case examples to the routing prompt is the fitting technique. In the Claude Cookbook's retrieval augmented generation (RAG) guide of July 2, 2024, an answer generated by Claude 3 Haiku and judged correct by Claude 3.5 Sonnet said that examples of edge cases improve Claude's routing of support tickets. It named four kinds:

- implicit requests
- emotional prioritization
- intent versus routing
- issue prioritization

Lena can pull a real ticket of each kind from her queue, pair it with the destination she wants, and include those pairs in the prompt.